**Decision guide: which MCP message pattern fits the interaction?**

The 2026-07-28 revision of the Model Context Protocol (MCP) specification gives clients and servers three core message patterns, each a way of combining JSON-RPC requests, responses, and notifications. The choice depends on what the interaction needs.

**The client wants an answer that the server can produce alone.** Request and Response fits this case. The client sends a request, and the server replies with a result or an error. For work that takes a while, the server MAY send notifications scoped to the request while it is in flight, for example `notifications/progress` or `notifications/message`. These are optional, so a client may get the response with nothing before it.

**The server cannot finish without something from the client.** Multi Round-Trip Requests covers this. The client input in question is sampling, elicitation, or roots. The server answers the request with an `InputRequiredResult`, and the client retries that request, this time including the matching `inputResponses`.

**The client wants to hear about changes as they happen.** Subscribe and Notify is the pattern for change notifications such as list changes and resource updates. The client sends a `subscriptions/listen` request, and the reply is a long-lived stream of the notification types it requested.

| Need | Pattern | Key identifiers |
|---|---|---|
| A result, with optional updates along the way | Request and Response | `notifications/progress`, `notifications/message` |
| Client input to complete a request | Multi Round-Trip Requests | `InputRequiredResult`, `inputResponses` |
| List changes or resource updates | Subscribe and Notify | `subscriptions/listen` |